A field engineer named Ingrid codes from a ship whose satellite link drops without warning. Using Claude Code on the direct Anthropic API, she waits three minutes each time before a dead reply finally fails, and she has taken to pressing keys and restarting.

She wants the byte-level watchdog, the timer that aborts a streaming response when no bytes arrive on the wire, to fire sooner. `CLAUDE_BYTE_STREAM_IDLE_TIMEOUT_MS` sets that watchdog's timeout and leaves the event-level watchdog, which watches for parsed response events, as it was:

```bash
export CLAUDE_BYTE_STREAM_IDLE_TIMEOUT_MS=60000
```

Claude Code clamps the value to between 10 seconds and 30 minutes. The shared `CLAUDE_STREAM_IDLE_TIMEOUT_MS` couldn't do this job, because values below 5 minutes are raised to 5 minutes. When both are set, the byte-specific variable takes precedence for the byte-level watchdog. With `CLAUDE_STREAM_FIRST_BYTE_TIMEOUT_MS` unset, it also changes the deadline for response headers.